On her first day maintaining a city council's meeting-transcription tool, a new IT hire finds two blank entries in the configuration: one for a Zoom key and one for a Zoom secret. Nobody left a note about where the values come from.

Both are Build-platform credentials. The scribe skill of the partner-built Zoom plugin, in Anthropic's knowledge-work-plugins GitHub repository, says in its environment-variable reference that they are found in the Zoom developer portal, on the Build app credential page. From there she takes the issuer key for `ZOOM_API_KEY`, which is used in the `iss` claim of the JWT (a signed authentication token). She also takes the signing secret for `ZOOM_API_SECRET`, which is used for `HS256` JWT generation.

Both variables are required for JWT authentication, so she fills in the two entries with the real values from that page.